**Scope of `server_timeout` and the no-token case**

`server_timeout` has a narrow scope: the Claude Messages API puts it in `stop_reason` only when the request enables Resumable Messages, a beta feature that lets one turn span several requests. Other requests never receive it. After such a stop, `stop_details.resumption.type` splits the handling in two. The value `available` leads to resuming the turn with the token. Every other value leads to the Resumable Messages troubleshooting case titled "The response has no token".